Every hotel that buys Samira's booking software gets its own server address, so she can't see how one directory entry could point at all of them. Her first idea is to submit a separate listing per customer.

The Connection step of the Claude Connectors Directory developer portal, at claude.ai/directory/manage, handles this case. Normally an author connects the MCP server by pasting its `https://` URL or by choosing a custom connector already added to Claude. When addresses differ between users, the author selects **Users connect to different URLs** and then picks **Multiple URLs** or **URL pattern**.

There is a condition: a listing that uses either option can be published only once it has the **Verified** label. The default automatic approval as a Community connector isn't enough for Samira to publish.